Two fields in a marina's boat-registration tool are validated by regular expressions. After the developer turned on `strict: true` for this Claude API tool, each field produced a different request-time error. The hull-number expression used a word boundary, and the berth-code expression used a lookbehind.

A strict tool's `pattern` field can fail in two separate ways. `Unsupported regex feature in pattern field: ...` means the pattern uses something that strict mode can't compile, such as a backreference, a word boundary or a large `{n,m}` range. Simplify that pattern, which here means dropping the word boundary. `Invalid regex in pattern field: ...` means the pattern has a lookahead, a lookbehind or a syntax error. Remove any lookahead or lookbehind and correct the syntax, which covers the berth code. In both messages, `...` stands for text that varies.